**`BetaComputerConfirmContext` as a TypeScript type import**

`BetaComputerConfirmContext` is a type exported by `@anthropic-ai/sdk/helpers/beta/toolsets`. It describes the `ctx` argument of `confirm`, the approval function of the beta computer toolset in Claude's TypeScript SDK: `ctx.member` names the tool and `ctx.input` holds its input. `askUser()`, the display helper `shown()` and the driver class `MyDesktop` come from your code.

```typescript
import type { BetaComputerConfirmContext } from "@anthropic-ai/sdk/helpers/beta/toolsets";

const ASK_FIRST = new Set(["type", "key", "hold_key"]);

async function confirm(ctx: BetaComputerConfirmContext): Promise<boolean> {
  if (!ASK_FIRST.has(ctx.member)) {
    return true;
  }
  return askUser(`Allow the "${ctx.member}" tool with this input?\n${shown(ctx.input)}`);
}

const desktop = new MyDesktop(display, { confirm });
```

Tools outside the set are approved automatically, even those implemented later.